Each greenhouse that signs up for a crop-monitoring service should get its own place where the agent keeps growing notes from season to season. The signup handler needs one call to set that place up, with a readable label.

On Claude Managed Agents (beta), that place is a memory store: persistent, workspace-scoped memory that survives across sessions. The CreateMemoryStore operation makes one and accepts `name`, `description` and `metadata`.

```http
POST /v1/memory_stores
anthropic-version: 2026-10-21
anthropic-beta: agent-memory-2026-07-22
x-api-key: <key>

{"name": "north-greenhouse", "description": "Growing notes for the north greenhouse"}
```

The handler can also send `metadata` alongside those two fields. The beta header must be `agent-memory-2026-07-22`, because adding `managed-agents-2026-04-01` to the same memory store request returns a 400. Once created, the store is attached through `resources[]` at session-create time.